**Briefing for law firms: what the Clio plugin needs and what it can reach**

*What it is.* The Clio plugin in the Claude marketplace connects Claude to Vincent, Clio's legal AI agent, along with Clio Library and Clio Docket. Lawyers use it to research the law, analyze dockets and build case strategy, and the work cites back to the sources underneath it.

*What it requires.* Clio Work is a prerequisite. Beyond that, the user's plan determines which features and which jurisdictions are available, so two firms on different plans may not see the same coverage.

*Which firm records it works with.* The plugin also works with the firm's own records in Clio Manage. From a conversation in Claude, a user can:

- check a matter's status, its parties and its deadlines;
- find documents and notes;
- review tasks and the calendar;
- log time.

*How changes to records are handled.* Vincent does not create or alter a record without asking first. Claude relays that request to the user, who decides.

*Where the data is governed.* The plugin's marketplace listing states: "Your matters and firm data stay securely governed in Clio. Claude reaches only what your Clio permissions allow." By that account, the permissions that a person already holds in Clio set the boundary of what Claude can see for that person.

*Summary of the limits.* Four conditions apply. Clio Work is needed to use the plugin at all, the plan sets features and jurisdictions, Clio permissions set reach, and Vincent asks before a record is created or changed.